Seeing `/doctor` still work after disabling bundled skills in Claude Code is expected behavior. To hide that command, the environment variable to use is `DISABLE_DOCTOR_COMMAND`. Built-in commands such as `/init` likewise remain available for you to type, while the model has them hidden from it. This is how Claude Code behaves when `CLAUDE_CODE_DISABLE_BUNDLED_SKILLS` is set to `1`, the variable that removes bundled skills and bundled workflows.